**JIT or SCIM provisioning and Enterprise seat assignment**

JIT and SCIM are ways of provisioning users into a Claude Enterprise organization. On plans with the single Enterprise seat, a user provisioned by either method receives an Enterprise seat automatically at the moment they are added. This depends on a seat being available in the organization's allocation, its total number of seats. When none is free, provisioning will not complete until an owner purchases an additional seat.